**Plan-first prompting: result and price**

Plan-first prompting means telling Claude Opus 5.6, in the system prompt, to state its plan in a sentence or two before starting and to give short updates while it works. It addresses a tendency in agentic coding, where the model can call tools before the user has heard what it intends to do. In Anthropic's testing, the model reliably shared its plan first once prompted this way, and its output token use rose by about 10 percent.